**A tool call that stops halfway**

Kenji is building a calendar assistant on the Claude API. Now and then, Claude's request to run his scheduling function arrives cut off in the middle, and he has started writing code that guesses the missing arguments.

The truncated piece is a tool use block, the part of Claude's response that asks for a tool to be run. It can be left incomplete when the response reaches the `max_tokens` limit set on the request. The fix recorded in the evaluation of the Claude Cookbook's Retrieval Augmented Generation guide (July 2, 2024) is to retry the request with a higher `max_tokens` value.

For Kenji, this means dropping the guessing code. When a response contains an incomplete tool use block and the cause is the `max_tokens` limit, his application sends the request again with `max_tokens` raised.